**Claude Fable 5.2 token limits**

Claude Fable 5.2 has a 1M token context window and 128K max output tokens, as stated in Anthropic's claude.com changelog. The context window is the amount of text, measured in tokens, that the model can work with at once, and max output tokens is the ceiling on what it generates in a response. Its model ID is `claude-fable-5-2`.